An "open" script, in the vocabulary of async tools for Claude Managed Agents (beta, select models), is one that has met neither of two closing conditions. The first is that the server ends it. The second has two parts that must both hold: the script's code has completed, and none of its calls is open, meaning that each has a result. A script is the short code that the agent writes to call its tools.